Priya seeds twenty test transactions into MongoDB Atlas and runs a search in the very next notebook cell, worried that the query will miss documents she just inserted. Her instinct is to add a fixed sleep. The underlying issue is that Atlas Search is eventually consistent, so an index may not yet reflect new documents.

The Claude Cookbook's fraud-review example for Claude Managed Agents (published June 22, 2026) handles this in Python with two of its own helpers. `ensure_indexes` creates the vector and Atlas Search indexes if they are absent. The notebook blocks until both are queryable and reflect the freshly seeded documents, and it stops if `preflight` reports a problem. Here `coll` is the collection and `EMBED_DIM` is a constant imported in the notebook's setup cell.

```python
ensure_indexes(coll, dim=EMBED_DIM)
check = preflight(coll)
for issue in check["issues"]:
    print("PREFLIGHT:", issue)
assert check["ok"], "Fix the preflight issues above before continuing."
```